**Q: With the Claude Platform's advisor tool, my code has to catch the tool call, send the context to Opus in a second request and pass the answer back, correct?**

No, none of that falls to your code. The advisor tool, introduced in beta on April 9, 2026, is a server-side tool, and the model handoff happens inside a single `/v1/messages` request. Anthropic says Sonnet and Haiku know to invoke it when they need guidance; its launch evaluations used Sonnet 4.6 and Haiku 4.5. The executor, meaning the model running the task, decides when to invoke the tool. When it does, Anthropic routes the curated context to the advisor model and returns the plan, and the executor continues within that same request. There are no extra round-trips and no context management.